**Lecture notes: what sets each plugin component in motion**

A Claude Enterprise plugin is a package that extends Claude for an organization's members, and it can hold any mix of six component types. Sorting them by what starts or connects them makes them easier to tell apart.

*Started by Claude.* A skill is a set of instructions and files, and Claude loads it when a task calls for it. An agent is a helper assistant carrying its own instructions, and Claude can pass it part of a task.

*Started by the member.* A command is a saved prompt. The member types `/` and then the command's name to run it.

*Started by an event.* A hook is an action that fires automatically when something happens in a session, for example just before Claude uses a tool.

*Reaching outside tools.* An MCP server uses the Model Context Protocol to connect Claude to tools and data in another system. A CLI is a command-line program that the plugin allows Claude to run.

Every plugin sits in a container called a marketplace, and its name is unique within that marketplace. A marketplace has an owner, either the organization or, for a personal marketplace, one member. It also has a source. With the source `manual`, plugins arrive by upload, in claude.ai or, for an organization marketplace, through the Plugins API.

The Plugins API, which is available only to Claude Enterprise organizations, reports whose marketplace holds a plugin in `owner.type`. The value `organization` means that installation settings decide who can use the plugin and that the API can manage it, although a plugin in a Git-synchronized marketplace accepts no uploads or deletes there. The value `user` means that the plugin is in one member's personal marketplace and that shares decide who can use it.